**Q: The ACME demos are nice, but I want a commerce agent that talks to our own systems. Is there tooling for that, and do I still need the repo checked out?**

There is, and yes, keep the clone. The commerce-builder plugin for Claude Code scaffolds a commerce agent on the anthropics/commerce-agents packages against your own systems, and it can also review an agent you already have. The plugin reads the cloned repository as its reference, which is why you need it. With the repo cloned, install the plugin like this:

```bash
claude plugin marketplace add anthropics/commerce-agents
claude plugin install commerce-builder@claude-commerce-agents
```

The first command adds the repository as a plugin marketplace, and the second installs commerce-builder from it. The plugin's files are in `plugins/commerce-builder/`.